A pet food company labels retired formulas in Microsoft Purview and wants those uploads refused. Its administrator left file contents switched off, so the developer fears there is nothing to inspect.

There is. Inference hooks file checks (beta, for Claude Enterprise organizations with **Check files** on) send the AI security server a file frame whose `file` object always has two members. `content` is the file itself or the reason it isn't sent, and `sensitivity_labels` is what Anthropic found when it looked for labels. With **Send file content** off, they can look like this:

```json
{
  "sensitivity_labels": {
    "type": "found",
    "labels": [{
      "type": "mip",
      "label_id": "33333333-3333-3333-3333-333333333333",
      "entra_tenant_id": "44444444-4444-4444-4444-444444444444"
    }]
  },
  "content": {"type": "not_sent", "reason": "not_enabled"}
}
```

The server can match `label_id` without the file. It should check `sensitivity_labels.type` first, since that can also be `unreadable`, `not_applicable` or `not_checked`.